Region requirements are one thing to check before deploying a service on Claude Platform on AWS, and authentication is another. For the second, a developer needs to know how SigV4 authentication works on this route, in what order credentials take precedence, and how short-term API keys fit in. The `workspace_id` value is part of the setup too. All of these topics, along with per-language examples of the `AnthropicAWS` SDK client, are explained at `https://platform.claude.com/docs/en/build-with-claude/claude-platform-on-aws.md`.